A beekeeping-supply shop has a pre-launch checklist for its new hive-care helper: AWS credentials, region, model ID. The helper will call Claude Opus 5.6 on Amazon Bedrock, and one item is missing from the list.

Claude Opus 5.6 is a Covered Model, so confirm that you meet its data retention requirement before the first call. Covered Models require 30-day data retention unless you qualify for zero data retention.

- If retention is already on for your AWS account in that region, Claude Opus 5.6 prompts and responses are retained too. A project can have its own setting.
- If retention is off and Anthropic or AWS hasn't confirmed zero data retention for your account, Bedrock rejects requests to this model. Open the model's card among AWS's Anthropic model cards and follow its instructions to enable 30-day retention.

In AWS GovCloud (US), Claude Opus 5.6 is offered only with zero data retention, to eligible customers.